Volunteers at an animal shelter use a Claude-based adoption matcher. Its prompt holds a one-line greeting, care guidelines, breed background, several tool definitions and the applicant's answers. Hoping to save money, the developer marked only the greeting for reuse and saw no change.

Claude prompt caching pays off on content that is stable and reusable: system instructions, background information, large contexts and frequent tool definitions. In this matcher, the care guidelines, breed background and tool definitions qualify. The applicant's answers differ each time, so they belong after the cache breakpoint, the block marked with `cache_control`.

Size matters too. The cached portion must contain at least the minimum number of tokens, and that minimum depends on the model and platform. A single greeting is the first suspect. After widening the cached portion, confirm that `cache_creation_input_tokens` and then `cache_read_input_tokens` in `usage` show activity.